After a server migration, Owen's users can no longer fetch his Claude Code plugin catalog. The old `https://` address now forwards to a plain `http://` one.

That redirect is the problem. When Claude Code downloads `marketplace.json` from a `url` marketplace source, meaning users added the marketplace by the file's URL, a redirect to a different origin must use `https://`. It also can't point at a loopback, link-local or cloud-metadata host. A redirect from `https://` to `http://` therefore fails, and Owen has to make the target an `https://` address.

While he reconfigures the server, he should check two more limits that make the download fail. The `marketplace.json` file can be no larger than 5 MiB, and his server has 10 seconds to respond.